# Comparing the two activity categories in the Claude Platform Compliance API

The Compliance API on the Claude Platform gives admins programmatic access to their organization's audit logs. As of Anthropic's announcement on March 30, 2026, it tracked two categories of activity: admin and system activities, and resource activities.

| | Admin and system activities | Resource activities |
|---|---|---|
| Definition | Actions that modify access to resources or their configuration | User-driven actions that create or modify resource data |
| Anthropic's examples | Adding a member to a workspace, creating an API key, updating account settings, modifying entity access | Creating a file, downloading a file, deleting a skill |

The distinction lies in what an action touches. When someone creates an API key or adds a workspace member, access or configuration changes, and the event belongs to the admin and system category. When a user creates a file or deletes a skill, resource data is affected, and the event is a resource activity. Anthropic describes resource activities as covering actions that may affect data or allow resources to access sensitive information, with direct interactions with the model excluded.

Taken together, the two categories cover user login and logout events, account setting updates, workspace changes, and other organizational audit events.

Neither category includes inference activities, the term Anthropic uses for things such as user interactions with the model or model activities. The Compliance API does not log them, so a user's file download appears in the audit logs while that user's interactions with the model do not.